**Q: Exam prep tools in Claude for Legal?**

The `law-student` plugin in Anthropic's Claude for Legal has three aimed at exams. Bar Prep Coach (`/law-student:bar-prep-questions`) offers jurisdiction-aware practice for the MBE (Multistate Bar Examination) and for essays, targeted at your weak subjects. IRAC Grader (`/law-student:irac-practice`) takes an essay written in IRAC form (issue, rule, application, conclusion) and grades it on structure, issue-spotting, rules and analysis. Exam Forecaster (`/law-student:exam-forecast`) analyzes past exams from the same professor and forecasts the likely emphases. Each one runs as a slash command once the plugin is installed.